**Q: Someone mentioned there are terms to agree to for end-customer ZDR. What are they called, and which console are they in? We're on Claude Platform on AWS now and adding Google Cloud later.**

They're the **Platform Zero Data Retention terms**, and you accept them in the Verification Portal. That applies to zero data retention (ZDR) for end customers on Claude Platform on AWS and on Claude Models on Google Cloud (Anthropic managed). Look up how to open the portal for the platform you're on.

Check which Google Cloud offering you're adding. Claude Models on Google Cloud (Google managed) is a separate platform with its own setup: you link projects there, and if you offer ZDR, you plan how to separate traffic with your Anthropic account team before linking anything.